Dana, a freelance bookkeeper, was about to let an AI assistant work with her Firefox browser through the Firefox Control plugin from the Claude marketplace. Her question was simple: once it is connected, can it read every page she opens? The plugin's listing says it cannot do so unprompted. Before Firefox Control accesses any webpage content, the user must give explicit consent, and that consent is required separately for each domain. It is granted through browser-side permissions, meaning the approval happens in the browser. If Dana allows a supplier's website, that approval does not stand in for the consent needed on a different domain; each new domain needs her own explicit yes before its content can be read.